A dentist thinking of buying a second practice holds a polished valuation and is tempted to sign on the strength of it. Her brother asks how far such numbers can be trusted.

If the figures came from the `creating-financial-models` skill, a custom skill for Claude in Anthropic's claude-cookbooks repository, the skill's own limitations and disclaimers apply. It warns that "Models are only as good as their assumptions" and that past performance doesn't guarantee future results. It adds that market conditions can change rapidly and that regulatory and tax changes may affect results.

Two further statements concern how the output should be used. Interpretation requires professional judgment, and the skill is "Not a substitute for professional financial advice". By the skill's own terms, the dentist's valuation depends on the assumptions behind it and does not replace advice from a financial professional.